**Q: Which Microsoft permission does Claude need to open something through the Microsoft 365 connector? Is there one "read" scope?**

No single scope covers it. For work or school accounts, the Microsoft 365 connector opens items by URI with its `read_resource` tool, and the required permission depends on what is being read:

- Files: `Files.Read.All`
- SharePoint pages: `Sites.Read.All`
- Email: `Mail.Read`, or `Mail.Read.Shared` for shared mailboxes
- Calendar events: `Calendars.Read`, or `Calendars.Read.Shared` for shared calendars
- Teams chats: `Chat.Read`
- Teams channels: `ChannelMessage.Read.All`
- Meeting transcripts: both `OnlineMeetings.Read` and `OnlineMeetingTranscript.Read.All`

Transcripts are the one case that takes two permissions together. These permissions are delegated, so Claude reads only what the signed-in user already has access to in Microsoft 365.